A public library's catalog helper has a "quick lookup" button that should skip reasoning and a "research help" button that should allow it. The developer rotates among several Claude models and wonders what each Messages API request must say.

The feature involved is adaptive thinking: Claude determines per request whether to think and for how long. In the Messages API it is on by default. Where it is off by default, the request turns it on, and the same setting also works on models that think by default. In Python:

```python
client = anthropic.Anthropic()

response = client.messages.create(
    model="claude-opus-5-6",
    max_tokens=16000,
    thinking={"type": "adaptive"},
    messages=[{"role": "user", "content": "Plan a reading path on Byzantine trade."}],
)
```

For quick lookups, `thinking: {"type": "disabled"}` turns thinking off, but only on models that accept that value. Otherwise `low` effort makes Claude think as little as possible.